**What should my ticket to the DBA say about `_upgraded`?**

*We restored self-hosted Claude Managed Agents on Kubernetes, and I have no admin rights on Postgres. I'd like the `_upgraded` database removed. What do I ask for?*

Ask a database administrator to connect to the `postgres` database and run this statement, with your database's name in place of `<database>`:

```sql
DROP DATABASE <database>_upgraded;
```

Before filing the ticket, confirm that the data can go. `<database>_upgraded` still holds the records that clients wrote between the backup and the restore, which the restored deployment no longer has. The deletion can't be undone, so request it only when you're sure that those records are no longer needed.